**Image options (a) to (c), and why the Files API is outside them**

Under preserved thinking on the Claude API (Claude Fable 5.2, Sonnet 5.5+ and other supporting models), editing sent history invalidates later reasoning, which sets this order of preference for images:

- (a) Downscale at ingestion, the only option that loses nothing.
- (b) Return generated or fetched images inside the `tool_result` of the tool that produced them.
- (c) Apply a deterministic client-side cap with headroom, only if unavoidable. Each crossing of the cap is still an edit.

The Files API (`file_id`) handles bytes that would drift between turns. It is not a cap.